A leftover path that cannot be deleted does not fail a fix run in the Claude Security plugin for Claude Code. The user sees a printed warning instead. The deletions involved are those that clear the temporary patch working ground after the products are written, and every one of them is confined to that directory layout exactly. Both rules govern the cleanup step of `patch_artifacts.py`.